# Questions and answers: what Claude Managed Agents on Amazon Bedrock records, and what is provisional

These answers apply to the Claude Managed Agents beta on Amazon Bedrock, whose live events come from `GET /anthropic/v1/sessions/{session_id}/events/stream`.

**Can I replay streaming previews from a session's history?**
No. `event_start` and `event_delta` never appear in event history. They reach only the stream connections that opted in through `event_deltas`.

**What does `event_start` contain?**
Just the type and id of the event it previews. Any number of `event_delta` events, including none, follow under the same event id. The buffered event, meaning the finished event with that id, normally ends the preview.

**Are the deltas enough to rebuild the content?**
Not reliably. They are best-effort increments that may stop early. The complete content is in the buffered event whose id matches `event_id`. When an error or interrupt ends the model request early, that event is never produced, and the request's terminal `span.model_request_end` closes the preview.

**My `user.mcp_elicitation_response` came back in the send-events response. Was it applied?**
Not necessarily. This event answers an `agent.mcp_elicitation`, an MCP server's request that a person act, such as signing in at a link. The send-events response includes the event for each answer you send, applied or not. The event list contains only the answer that the service applied.

**The person needs a fresh link. Can I request one?**
Send `accept` as the answer. Whether a link follows depends on the MCP server, because a new link comes only if the server asks again.